`.model(String)` is an overload on the `MessageCreateParams` builder in the Anthropic Java SDK that takes a Claude model id as plain text. It works for every model id. The typed `Model.*` constants lag behind model launches, so the string form lets code name a model such as `"claude-opus-5-6"` whether or not a constant for it has been added.

```java
MessageCreateParams params = MessageCreateParams.builder()
    .model("claude-opus-5-6")
    .maxTokens(16000L)
    .addUserMessage("What is the capital of France?")
    .build();
```